Two errors can stop a Claude request with a JSON output schema before the model runs: a 429 `rate_limit_error` with code `schema_compilation_rate_limit_exceeded`, and a 529 `overloaded_error` during busy schema compilation. The advice for both includes retrying later. In one setting the API does the retrying itself, stopping at expiry: when the request is part of a batch.